**Q: I've got agents and environments in git now. Which folder do sessions and uploaded files go in?**

Neither has one. The Anthropic CLI's `ant apply` (`ant` 2.18.0 or later) syncs Claude Managed Agents agents, environments, skills, memory stores, vaults and deployments. It does not manage sessions, uploaded files or credentials.

Each of those has its own route. Sessions are dynamic and normally created per task by your application through the SDK, or from the shell with the IDs recorded in `claude-lock.json`:

```sh
ant beta:sessions create --agent "$AGENT_ID" --environment-id "$ENV_ID" --title "Task"
```

Files are uploaded with `ant files upload`, whose `--file` flag takes a bare path. Credentials are added to a vault with `ant beta:vaults:credentials create` or an SDK.